**Q: A reviewer flagged server-side request forgery risk on our MCP tunnel proxy. I figured OAuth on the servers had that handled. Wrong?**

OAuth does a different job. For MCP tunnels on Claude Platform (research preview), the proxy's primary defense against server-side request forgery, or SSRF, is the `upstream.allowed_ips` setting.

Fill it with CIDR ranges (blocks of IP addresses), and pick the smallest ones that still cover the MCP servers sitting behind the tunnel. If an entry is wider than your servers need, narrow it.

Keep OAuth on every upstream MCP server all the same, since it adds defense in depth over the tunnel's transport authentication and allows user-level authorization. When the reviewer asks specifically about SSRF, though, the thing to show is a tight `upstream.allowed_ips` list.